`cmek_key_disabled` and `cmek_key_unreachable` are two Claude Messages API error codes for problems with a customer-managed encryption key (CMEK), the key held in your key management service (KMS). The first arrives with a 400 error and means that the workspace's key is disabled. The second arrives with a 503 error and means that Anthropic can't reach the key, for example during a KMS outage. You can retry requests that fail with the second code.